Copying from her monitoring vendor's setup guide, a developer on a library book-recommendation kiosk has `https://gateway.example.com/otlp/v1/traces` on her clipboard, ready to tell the Claude API where to send request traces.

In a Claude OpenTelemetry destination, the **OTLP endpoint URL** is the base HTTPS URL of the platform's OTLP/HTTP endpoint. The Claude API appends `/v1/traces` itself, so she should drop that suffix and enter `https://gateway.example.com/otlp`. A path prefix like `/otlp` is allowed. The URL needs a hostname, not an IP address.

The Admin API takes the same base URL; this Python SDK call requires admin credentials:

```python
client = anthropic.Anthropic()

destination = client.organization.telemetry_destinations.create(
    endpoint_url="https://gateway.example.com/otlp",
    headers={"authorization": "Bearer YOUR_OBSERVABILITY_API_KEY"},
    traces={"content_mode": "metadata_only"},
    workspaces={"type": "all"},
)
```

If she later sets a **Traces endpoint URL**, the API uses that URL instead.